Five IAM actions in the `aws-external-anthropic` namespace govern batch processing on Claude Platform on AWS:

| Action | Routes |
| --- | --- |
| `CreateBatchInference` | `POST /v1/messages/batches` |
| `GetBatchInference` | `GET /v1/messages/batches/{id}` and `GET /v1/messages/batches/{id}/results` |
| `ListBatchInferences` | `GET /v1/messages/batches` |
| `CancelBatchInference` | `POST /v1/messages/batches/{id}/cancel` |
| `DeleteBatchInference` | `DELETE /v1/messages/batches/{id}` |

`GetBatchInference` is the only one of the five that authorizes two routes. The list action is spelled with the plural `Inferences`, unlike the other four.